**Q: Both kinds of company record in Common Room prospecting come out of my own workspace, right?**

No, only one of them does. The Prospector usage guide in the Common Room plugin's prospect skill (in the anthropics/knowledge-work-plugins repository on GitHub) gives each object type a different origin. `Organization` records come from the Common Room workspace, and each carries a full profile plus signal history. `ProspectorCompany` records are net-new companies, drawn from Common Room's external data graph. A company returned as a `ProspectorCompany` therefore comes from outside the workspace, while an `Organization` is an account that is already in Common Room.